**Questions developers ask about Claude Fable 5.1 before upgrading**

*Do my Claude Fable 5 prompts need a rewrite?*
Generally they don't. Prompts written for Claude Fable 5 should perform well on Claude Fable 5.1 as they are. A handful of behaviors differ, and Anthropic's prompting guidance on those differences applies to Claude Mythos 5.1 as well as Claude Fable 5.1.

*Which differences affect written answers?*
With Claude Fable 5.1, watch for prose that runs long and dense, chat replies that have less structure than the content calls for, and summaries that repeat the wording of retrieved material without marking it as a quotation. Answers about charts and dense images can also miss detail.

*I already chose an effort level for Claude Fable 5. Can I keep it?*
Test it again first. Effort trades intelligence against latency and cost, and a level's name doesn't stand for the same amount of thinking on every model. A sweep across levels done on Claude Fable 5 should be repeated on Claude Fable 5.1.

*Where is the improvement largest?*
Claude Fable 5.1 improves on Claude Fable 5 across effort levels, and the gap is widest at the higher settings. At `medium`, it roughly matches Claude Fable 5's results for less money. Moving down to `medium` or `low` is sensible where your own evals show that quality holds.

*Can a request be declined?*
Yes. Claude Fable 5.1 runs safety classifiers, and a response can come back with `stop_reason: "refusal"`. False positives occur, so an ordinary coding request with nothing harmful in it can receive this stop reason too.